**Google Cloud Storage activation fails again right after I reapply**

*Activating my GCS bucket for Enterprise Frontier Safeguards failed a check. I fixed things, applied the setup again, and retried immediately. Is that the right procedure?*

Add a pause. For a Google Cloud Storage bucket, the Admin API request that activates External Storage (customer-owned storage for Enterprise Frontier Safeguards, in beta) reports a failed check as a 400 error whose `error.details.error_code` is `storage_verification_failed`. Follow every `message` listed in `error.details.failed_checks`. If you apply the setup again, let 10 minutes pass before resending the request. One more case to watch for: when a `message` tells you to create new External Storage, activate that new one in place of the original.